**Q: I parse Claude Code's stream-json output. Can I see subagents that were launched by other subagents, and how do I tell who spawned them?**

Claude Code 2.1.219 (July 24, 2026) added nested subagent forwarding to stream-json. Subagents spawned at depth 2 or deeper, meaning those started by another subagent, appear in the stream when the `--forward-subagent-text` flag is set. Each is keyed by the `tool_use` id of the Agent call that spawned it, so use that id to match a nested subagent's output to its spawning call. The same release raised the default subagent nesting depth from 1 to 3.